Hit ratio, misses, tokens re-cached, and warm/cold state describe how a session's prompt cache is doing. Starting with version 2.1.251, Claude Code shows these for each session on a dedicated line in `/cost`. Anyone writing a status line script can get the counterpart of that line as an object, which Claude Code names `prompt_cache`.